**Q: If a developer sends Anthropic feedback about a Claude Code session, will we always see that in our activity log?**

Not always. The relevant type in the Compliance API feed (GET `/v1/compliance/activities`) is `ccr_session_feedback_submitted`. It records that a user sent feedback on a Claude Code session to Anthropic along with part of the session's transcript, or with the ID of a model response in that session. The `session_id` field, for example "cse_01HX...", identifies the session that the feedback concerns.

Not every such report produces this activity. When the event is present, you know that feedback of this kind was sent. When it is absent, you can't conclude that none was, and a count of these events shouldn't be presented as the total number of feedback reports.